**I build a lot of iOS automations. Can Claude be one step in a longer flow, or is it limited to one-off questions?**

Claude can be a step. On iOS 18 and above, Claude for iOS provides the "Ask Claude" intent, and the Shortcuts app accepts it as a building block for more complex workflows. A single shortcut can chain several "Ask Claude" actions, or mix Claude with other apps and actions. You can also set up automated workflows and process Claude's responses in various ways. Plan for the fact that messages sent through "Ask Claude" count toward your overall usage limit, and that the shortcut uses the default model you see when you open the Claude app.